**An export that never reaches the agent**

Picture an agent on a self-hosted Claude Managed Agents server asking an MCP server for a big data export, and the response comes to 10 MiB. The model doesn't get the data. It reads an error, because the result was refused for its size. The rule at work is the 8 MiB limit, which applies to MCP tool results.